A consultancy has two client projects starting: Nadia's runs on Amazon's cloud, and Ben's runs on Google's. Each engineer wants Claude training that matches the platform of their project.

Claude Academy lists two cloud-provider courses under "Build with the API". Nadia's match is "Claude with Amazon Bedrock", which has 65 lessons and 8 quizzes and takes 8 hr. Ben's match is "Claude on Google Cloud", which has 66 lessons and 9 quizzes and takes 8.5 hr. Both courses offer a completion badge. The Google Cloud course is slightly larger, by one lesson, one quiz and half an hour. Their manager should budget roughly a full working day for each engineer and send them to academy.claude.com/courses.